In a code review at a furniture-moving marketplace, someone notices that the quote writer, the review summarizer and the email drafter each construct their own Claude client, on every job. The reviewer asks whether that costs anything.

It multiplies connection pools. A connection pool is a set of HTTP connections that requests check out, and in the Anthropic Ruby SDK every `Anthropic::Client` instance owns a separate one with a default size of 99. A client built per job gets its own pool and shares nothing with the others. For most settings, the recommendation is a single client created once for the application:

```ruby
ANTHROPIC = Anthropic::Client.new

ANTHROPIC.messages.create(
  max_tokens: 1024,
  messages: [{role: "user", content: "Hello, Claude"}],
  model: Anthropic::Model::CLAUDE_OPUS_5_6
)
```

All three features can use that constant, even from different threads, because client instances are threadsafe.